Which credential goes out with a call from the Claude Platform SDK or the `ant` CLI depends on the shell's environment. With no API key variable set and an `org:admin` token exported as `ANTHROPIC_AUTH_TOKEN`, each request carries the token, and the choice of active profile makes no difference. With a key still present, the clients pick the key and leave the token unused. The variable responsible is `ANTHROPIC_API_KEY`, which is why admin work on a Claude Console organization includes running `unset ANTHROPIC_API_KEY`.